# Self-test for operators of self-hosted Claude Managed Agents

## Questions

1. After a rollback to 0.16.x, a session on the Claude API reports `The block is bound to a different conversation` on each turn. Is it lost?
2. Which text accompanies the same failure on another provider?
3. A second session from the newer release fails with `unknown_error` after that rollback. Will upgrading revive it?
4. An MCP server returned `401`. The problem was corrected and a message was sent, but the tools are still missing. What comes next?
5. A worker is polling the environment, yet the session is stalled. Name another cause.
6. A turn ends with `tool_use_limit_reached_error`, and the message begins `This turn stopped because 5 model responses`. What should change?

## Answers

1. No. The text belongs to a `model_request_failed_error` that repeats on every turn, and such a session can continue after the next upgrade. A new session covers the work in the meantime.
2. `the model request failed with status 400`.
3. No. That session has ended and can't continue. Releases 0.16.x and earlier can't always continue a session that a newer release served, so start a new one.
4. Start a new session and give it a vault that holds the MCP server's credential. The server retries most failed MCP connections each turn, but it never retries some failures.
5. The session's memory stores may have failed to mount. That failure stalls a session, as does the absence of a worker, the process that runs tools such as `bash`.
6. The size of the request. Replies ran out of room during a tool call, so ask for the work in smaller pieces, and send a `user.message` to continue.